**What values does `minItems` accept in PHP?**

*Short one. Claude PHP SDK, structured outputs, array property. Is `minItems` a free number like `minimum`?*

It is not. In the `#[Constrained]` attribute, `minItems` is an API-enforced constraint, meaning it is sent in the schema, and it is limited to 0 or 1. `minimum` belongs to the other group, which the SDK strips from the schema and validates against the response.

A value of 1 makes the array non-empty:

```php
class Address implements StructuredOutputModel { use StructuredOutputModelTrait; public string $street; }

class Profile implements StructuredOutputModel
{
    use StructuredOutputModelTrait;

    #[Constrained(itemClass: Address::class, minItems: 1)]
    public array $addresses;
}
```

`itemClass` names the nested model used for the elements, and it is also sent in the schema. Together, the two arguments require `$addresses` to contain at least one `Address` object.